**Q: What's in the scaffold-component example skill for Claude Code?**

Delba de Oliveira's July 22, 2026 article on Claude Code verification loops places it at `.claude/skills/scaffold-component/SKILL.md`. A skill is a markdown file with frontmatter and a body of instructions, and this one scaffolds a new React component. Its frontmatter grants five tools, and its body takes a PascalCase component name and asks for three files: a typed function component, a React Testing Library test, and an index re-export. These are the relevant lines:

```
allowed-tools: [Read, Write, Edit, Bash, Glob]
```

```
Given a component name (PascalCase), create the following under `src/components/<Name>/`:

1. `<Name>.tsx`: function component with a typed props interface and a default export.
2. `<Name>.test.tsx`: React Testing Library test that renders the component and asserts it mounts without throwing.
3. `index.ts`: re-export the default and any named exports.
```